**Q: I come from reactive UI frameworks, so I expected my Claude Code mod's pane to update when I reassign a module variable. It just sits there. Why?**

What a mod draws is a snapshot: the result your `ui.render` hook gave the last time Claude Code ran it. Nothing new appears until that hook runs again.

Claude Code reruns it unprompted when the props of the render site (the pane, band, or other place being drawn) change, or when the terminal's width changes. It has no way to notice that a variable in your module was reassigned, and it doesn't rerun the hook on a schedule either. After changing your own variable, ask for the redraw with `$.ui.invalidate('ui.render')`.